# Code review: a provisioning script for a Claude API service account

A teammate submitted this shell snippet, meant to place a service account in a workspace through the Claude API endpoint Add Workspace To Service Account:

```bash
# ANTHROPIC_API_KEY holds our Admin API key
curl https://api.anthropic.com/v1/organizations/service_accounts/$SERVICE_ACCOUNT_ID/workspaces \
    -H 'Content-Type: application/json' \
    -H 'anthropic-version: 2026-10-21' \
    -H "Authorization: Bearer $ANTHROPIC_API_KEY" \
    -d '{
          "workspace_id": "workspace_id",
          "workspace_role": "workspace_billing"
        }'
```

**Route: approved.** The URL matches `POST /v1/organizations/service_accounts/{service_account_id}/workspaces`, the operation that adds a service account to a workspace with a chosen `workspace_role`.

**Role: change required.** The author copied `"workspace_billing"` from the response object's `workspace_role` field, whose `WorkspaceRole` type lists five values. Service accounts cannot hold the billing role. The request parameter has the narrower type `NoBillingWorkspaceRole`, limited to `"workspace_admin"`, `"workspace_developer"`, `"workspace_restricted_developer"` and `"workspace_user"`.

**Credential: change required.** The comment says that the bearer value is an Admin API key, which this endpoint does not accept. The variable has to contain an OAuth access token scoped to `org:admin`.

With the token swapped and the role set to workspace admin, the request reads:

```bash
# ANTHROPIC_API_KEY holds an OAuth access token with the org:admin scope
curl https://api.anthropic.com/v1/organizations/service_accounts/$SERVICE_ACCOUNT_ID/workspaces \
    -H 'Content-Type: application/json' \
    -H 'anthropic-version: 2026-10-21' \
    -H "Authorization: Bearer $ANTHROPIC_API_KEY" \
    -d '{
          "workspace_id": "workspace_id",
          "workspace_role": "workspace_admin"
        }'
```

Before merging, the placeholder `"workspace_id"` value still needs the tagged ID of the target workspace.